**Since Countersignatory puts a real person behind my agent, it won't let me use that person to get past a CAPTCHA or log in somewhere, will it?**

It won't. Countersignatory, the Claude marketplace plugin for buying a bounded human judgment, refuses certain tasks at intake. CAPTCHAs and bot checks are refused, and so is logging in or entering credentials. The list continues with contacting third parties, with medical, legal or financial advice, and with anything sexual or involving minors. The work Countersignatory does offer fits three templates: approval (approve or reject), verification (`true`, `false` or `cannot_tell`) and judgment (one label from up to 10), each answered with a reason.